`evaluation: {"type": "always_allow"}` on a Claude Managed Agents tool-use event reports that the resolved permission policy was `always_allow`. It comes with `evaluated_permission: "allow"`, and the call ran (on `agent.custom_tool_use`, `"allow"` instead means that the call is yours to run). Its counterpart, `evaluation: {"type": "always_ask"}`, reports a resolved policy of `always_ask`. That form comes with `evaluated_permission: "ask"`, and the call is paused for your approval.